# Wrong assumption, correct rule: configuring the Claude API `fallbacks` parameter

The `fallbacks` parameter lets the Claude API retry a policy-declined Claude Fable 5.2 request on another model. Its configuration rules are narrow, and four assumptions break them.

**"It goes on my usual `client.messages.create` call."** The parameter is in beta. In the TypeScript SDK it belongs on `client.beta.messages.create`, next to a `betas` entry:

```typescript
const response = await client.beta.messages.create({
  model: "claude-fable-5-2",
  max_tokens: 16000,
  betas: ["server-side-fallback-2026-07-01"],
  fallbacks: [{ model: "claude-opus-4-8" }],
  messages: [{ role: "user", content: "Draft a product description." }],
});
```

**"Any dated fallback beta will do."** The accepted value depends on how `fallbacks` is written.

| Form of `fallbacks` | Accepted beta values |
|---|---|
| Array, such as `[{ model: "claude-opus-4-8" }]` | `server-side-fallback-2026-06-01` or `server-side-fallback-2026-07-01` |
| Scalar, `"default"` | `server-side-fallback-2026-07-01` only |

A `server-side-fallback-*` string other than these two produces a 400 error.

**"A request body that works live also works in a batch."** The Batches API rejects `fallbacks`, so batched requests cannot have server-side refusal fallbacks. Remove the parameter when building batch requests.

**"Every cloud platform accepts it."** Amazon Bedrock, Vertex AI and Microsoft Foundry do not offer the parameter. For Claude Platform on AWS the wording is different: Anthropic's documentation does not list it there. On all four, the replacement runs on the client side. Register `betaRefusalFallbackMiddleware` on the TypeScript SDK client in place of sending `fallbacks`.